The error codes troubleshooting page is a short file in the `cobrowse-sdk` skill of the partner-built Zoom plugin for Claude, kept in the `anthropics/knowledge-work-plugins` repository at `partner-built/zoom-plugin/skills/cobrowse-sdk/troubleshooting/error-codes.md`. Titled "Error Codes Troubleshooting", it lists no codes of its own. Its one instruction reads: "Use official API guidance and startup diagnostics to map error behavior." It then refers Claude to two further resources, an Error Codes Reference and the official API documentation.